An answer that fit inside its output limit on Claude Haiku 4.5 might be truncated on Claude Haiku 5.5, even if the text is equally long. Claude Haiku 5.5 needs more tokens to represent the same words, so each token budget covers less text. The increase also shows up when measuring: token counting and the response's `usage` fields both give larger numbers. The request setting to revisit during migration is `max_tokens`, since a limit tuned for Claude Haiku 4.5 might now be too tight.